Staring at an empty folder, Henrik tries to guess which files a new exercise needs. He teaches programming at a community college and wants to give students an agent project about the campus course catalog, built inside the `anthropics/agent-sdk-workshop` repository.

Guessing is unnecessary, because the repo ships a starter directory, `extend/_template`. To create a new breakout, one of the agent folders kept in `02-breakouts/`, you copy that directory into `02-breakouts/` under a new name:

```bash
cp -r extend/_template 02-breakouts/course-catalog
```

The `-r` flag copies the directory with its contents, and the destination name is Henrik's choice. Because he works on the copy, the template stays available for the next project. From here he edits `02-breakouts/course-catalog/config.py` to pick tools and write a prompt, places JSON in `02-breakouts/course-catalog/data/`, and runs the result with `./workshop breakout course-catalog`.